**Q: My fixed-length chunks keep chopping words in half, and they read like fragments. Do I have to switch to a completely different method?**

Not necessarily. You are using size-based chunking, which splits text into equal-length strings, and the remedy for its problems is to add overlap between chunks. With overlap, each chunk includes some characters from its neighboring chunks, so the text near a boundary appears in more than one piece. In a RAG (Retrieval Augmented Generation) pipeline on the Claude API, this gives each chunk better context and helps keep words and sentences complete. It targets the known weaknesses of size-based splitting: words cut off mid-sentence, lost surrounding context, and headers separated from their content.